# Repository audit: five strings to search for before adopting Claude Sonnet 5.6

Several settings that work with Claude Sonnet 5.5 on the Claude API fail on Claude Sonnet 5.6, and a text search of the repository finds many of them. A good opening move is to have Claude list the breakage while it leaves the code untouched:

```text
/claude-api list what breaks moving to claude-sonnet-5-6. Don’t edit code.
```

The table below supports a manual pass afterward.

| Search for | Result on Claude Sonnet 5.6 | Fix |
|---|---|---|
| `between_tools` | `thinking: {"type": "between_tools"}` disables thinking on Claude Sonnet 5.5. Here it returns a 400 error starting `"thinking.type.between_tools" is not supported for this model.` | Remove it, since all requests use adaptive thinking. |
| `nullable` | With structured outputs or strict tool use, most keywords outside JSON Schema return a 400 error. | Remove or replace such keywords, even those that Claude Sonnet 5.5 accepts. |
| `computer_20251124` | This computer use tool, which Claude Sonnet 5.5 accepts on Amazon Bedrock, returns a 400 error. | Move to the `computer_toolset_20260801` toolset and update the agent loop. |
| The advisor tool's configuration (beta) | Naming Claude Sonnet 5.5 as the advisor returns a 400 error. | Choose a supported advisor, such as Claude Sonnet 5.6. |
| `output-300k-2026-03-24` | This beta header lifts the batch output limit on Claude Sonnet 5.5 and does nothing here. | Keep batch output within the standard limit. |

Two rows deserve extra care. The keyword `nullable` is only one example, so each schema should be read in full for other nonstandard keywords. For the batch header, the error comes from a `max_tokens` value above the standard limit, so deleting the header alone does not repair the request.